A product owner is turning a stack of Zoom SDK release notes into tickets. The notes mix renamed methods, new build requirements and removed features, and he wants a consistent way to sort them.

In the Zoom plugin's SDK Upgrade Workflow, part of the anthropics/knowledge-work-plugins repository, the fifth step extracts the required actions for each hop, a hop being one planned jump between versions. Actions are classified under six categories:

- Auth/token contract changes
- API renames/signature changes
- Initialization/lifecycle changes
- Event payload/callback changes
- Build/dependency/runtime requirements
- Feature removals/deprecations

A renamed method goes under the second heading, a new dependency under the fifth, and a dropped feature under the sixth. The sorting is repeated for every hop rather than once for the whole upgrade, and the workflow's final package includes a per-hop code/config change list.